The scientific-problem-selection skill, in the bio-research plugin of Anthropic's anthropics/knowledge-work-plugins repository, sets a standing rule for its troubleshooting option, the one used when a scientist shares a problem in a current project. The instruction to Claude reads: "Always include workarounds that might be useful whether or not the problem can be fixed easily." The rule therefore covers easy problems and hard ones alike.